Tomasz, a freelance translator on a Claude Max plan, opens Claude one morning and sees that the two choices in his message box, one for conversations and one for handing off tasks, are gone. He wonders whether something broke.

Nothing did. A message box that no longer shows "Chat" and "Cowork" options means he has the new Claude experience, which combines chat with Claude Cowork, the feature for complex, multi-step tasks. Every conversation can now take on a Cowork task, so he simply describes the work, and some instructions written for the earlier layout may look different on his screen.

The new experience is rolling out to Pro, Max and Ultra plans. On Team plans (in beta) and Enterprise plans, it is available where **Chat and Cowork unified** is turned on.